**Our ingestion pipeline watches a cloud storage bucket and makes no outbound API calls. Do we have to build a poller just for Anthropic's Safety Cases?**

Not necessarily. A Safety Case is something Anthropic sends your organization to investigate and respond to within 7 calendar days, and there are two channels for handling one. The first is the Safety Cases API, which is in beta and belongs to the Compliance API. The second is Safety Case files, which Anthropic can write to a bucket in your own cloud account. Files cover both directions: your team can read Safety Cases and respond to them that way.

The files borrow the API's field names, so most of what you learn about one format carries over. A few fields and behaviors differ, such as `schema_version`, which only the files have.